Several speculative searches going out together during a research task, or a handful of files being read at the same moment, are normal sights in an agent that uses one of Claude's latest models. No special prompt is needed to produce them. The same tendency applies to bash, where commands launched side by side can even become a bottleneck for the system that runs them. The common thread is that the calls are independent of one another, and the behavior is called parallel tool calling.